**My listener for Zoom Smart Embed messages just switches on the event type. I figured checking where the message came from was unnecessary. Is that fine?**

Not according to the Smart Embed postMessage Bridge Pattern in the partner-built Zoom plugin (anthropics/knowledge-work-plugins), which names origin validation as one of two things that Smart Embed's reliability depends on, alongside strict initialization order. Its `message` listener on `window` applies two checks before it switches on the type. It returns early when `event.origin` is anything other than `https://applications.zoom.us`, and it returns again when the payload has no `type` field:

```javascript
const ZOOM_ORIGIN = 'https://applications.zoom.us';

window.addEventListener('message', (event) => {
  if (event.origin !== ZOOM_ORIGIN) return;
  const payload = event.data;
  if (!payload?.type) return;
  // switch on payload.type here
});
```

Only messages that pass both checks reach the event dispatch.